Midway through a refactor, Kofi needs Claude Code to dig through an old billing module and report how it works. His habit has been to open a second terminal for such digging and copy the findings back by hand, so that the main conversation stays lean.

A Claude Code subagent does this job within one session. The subagent researches in its own separate context window, so the large file reads stay out of the main conversation's context. Only a summary and a small metadata trailer come back. Kofi sends the billing research to a subagent and continues the refactor with its summary.

In an illustrative example session, the subagent used 9,890 tokens in its own window, while its summary added only 420 tokens to the main context. Real counts vary with file lengths and setup.